The fictional runner-infra triage reference in Anthropic's oncall-kit has a correlation row for a capacity chart that flatlines after every deploy. When the metric emits one series per pod and a consumer reads the first series, the usual meaning is that the consumer is seeing a dead pod's last minutes and not the live fleet. The fix is to aggregate across series with max or sum at the query, and never to index into the series list.